`GetEnvironment` is an AWS IAM action on Claude Platform on AWS, written in full as `aws-external-anthropic:GetEnvironment`. It grants read access to a single environment and to that environment's work items. The action covers four routes:

```text
GET /v1/environments/{id}
GET /v1/environments/{id}/work
GET /v1/environments/{id}/work/{work_id}
GET /v1/environments/{id}/work/stats
```

The collection route `GET /v1/environments` is not among them; it maps to `ListEnvironments`.